NumbersGame MCP, which its Claude marketplace listing also calls Numbers Game, connects QuickBooks Online and Xero books to Claude. According to that listing, the point of the connection is that a user can ask questions about a client's ledger, meaning the client's accounting records, and then act on the answers without leaving the conversation in which the questions were asked.